**A "Buy" button is just a coordinate**

Placing an order on a desktop is an ordinary `left_click`, and sending a message may be nothing more than `type` followed by `key`. With the Claude SDK computer toolset (beta, Python and TypeScript), the approval function sees a tool and its input rather than what's displayed, so it isn't shown what lies under the pointer. The list of tools needing sign-off should follow from the reachable applications: a shopping site or mail client is a reason to include clicks. Enforce that list in the `confirm` callable you pass to the driver.